A legal team that wants contextual briefings, whether a daily summary, research on a topic or a rapid picture of an incident, can get all three from one command. That command is `/brief`, a skill named `brief` in `legal/skills/brief/SKILL.md` within the legal plugin of Anthropic's anthropics/knowledge-work-plugins repository on GitHub. Its output is workflow assistance rather than legal advice, so each briefing should go to a qualified legal professional for review before it is relied upon.